**Semgrep's MCP tool: scanning AI-written code before delivery**

Semgrep is a cybersecurity company that uses Claude in Amazon Bedrock to power many of its AI-assisted features. Anthropic's case study of the company describes Semgrep's vision of a future where AI both creates and secures software. Co-founder Drew Dennison expects less experienced engineers to generate more AI-written code as development becomes more accessible, and he said, “We need security tools embedded directly in the AI’s generation process, plus verification systems to audit code in the chain of thought.”

That vision led Semgrep to develop an open-source Model Context Protocol (MCP) tool. With it, an AI assistant like Claude can scan the code it has generated for vulnerabilities before handing that code over. The security check therefore sits between the moment the assistant writes code and the moment the user receives it.

The case study ties the design to three properties of Semgrep's core SAST (static application security testing) engine: it is fast, transparent and source-based. Given those properties, an MCP server makes it possible for large language models (LLMs) to call Semgrep dynamically as a tool.

Bence Nagy, Staff Engineer at Semgrep, stated the aim of the work this way: “We want to create a world where you can build an entire project with AI and be confident it’s secure and functional.” His goal names two outcomes for an AI-built project, security and working functionality, and he presents it as a world that Semgrep wants to create.